**NexusCore and NexusEdge Compared in viaNexus vAST**

The financial data marketplace viaNexus serves data to AI agents through its vAST MCP (Model Context Protocol) server. Agents can search and fetch from two named collections side by side.

| | NexusCore | NexusEdge |
|---|---|---|
| Kind of data | Reference data | Partner datasets |
| How it is offered | Bundled | Premium |
| How agents reach it | Search and fetch through the MCP server | Search and fetch through the MCP server |

**What agents can query.** Through the server, an agent can ask for real-time quotes, historical stock prices, financial statements, analyst forecasts, news and EIU global macroeconomic indicators. It can also query corporate events, which include dividends, splits, spinoffs and IPOs (initial public offerings).

**The wider catalog.** viaNexus lists its coverage as real-time and historical stock prices, dividends, stock splits, IPOs, corporate actions, fundamentals, news, earnings transcripts, index data, estimates and global macro data.

**Where the data originates.** viaNexus says that it sources its data directly from over 30 institutional data partners. The partners it names include EIU, MT Newswires, Aiera, BMLL, ExtractAlpha and IndexOne.

**What decides access.** An agent does not see every dataset in the marketplace. vAST enforces row-level permissions on the server, so the agent automatically discovers and queries only the datasets that the user's subscription authorizes. This is the mechanism that, in viaNexus's words, guarantees "institutional-grade license compliance."